`<frontend_aesthetics>` is a general-purpose prompt of roughly 400 tokens that Anthropic published on November 12, 2025, in the article "Improving frontend design through Skills." It gives Claude targeted guidance on four design dimensions: typography, color and theme, motion, and backgrounds. Its typography item asks for good fonts and names two generic ones to avoid:

```
- Typography: Choose fonts that are beautiful, unique, and interesting. Avoid generic fonts like Arial and Inter; opt instead for distinctive choices that elevate the frontend's aesthetics.
```